**How to start an earnings update with the equity-research earnings command**

The earnings command in the equity-research vertical plugin of anthropics/financial-services, an Anthropic GitHub repository, turns a company's quarterly results into a professional equity research earnings update report. The command lives in `plugins/vertical-plugins/equity-research/commands/earnings.md`. These steps cover what happens before any analysis is written.

1. **Supply a company and a quarter.** The argument hint reads `[company name or ticker] [quarter, e.g. Q3 2024]`. Claude is told to parse the input for both parts, and a fiscal-year form such as Q2 FY25 is also an accepted way to name the quarter.

2. **Answer the follow-up questions if something is missing.** When the input lacks these details, the command has Claude ask "What company's earnings would you like to analyze?" and "Which quarter? (e.g., Q3 2024)".

3. **Expect a freshness check.** The command marks this step **CRITICAL** and places it ahead of everything else that follows. Claude is instructed to search for "[Company] latest earnings results [current year]", to verify that the earnings release falls within the last 3 months, and to confirm that the transcript date matches the release date. If the data turns out to be stale, Claude is to tell the user and search for the latest.

4. **Let Claude collect the documents.** The command lists five inputs, each to be searched for in its latest version:
   - the earnings press release
   - the 10-Q filing from SEC EDGAR
   - the earnings call transcript
   - the investor presentation or supplemental materials
   - consensus estimates from Bloomberg/FactSet